# True or false: five claims about Claude adaptive thinking

With adaptive thinking, Claude settles per request whether reasoning is needed and how long it should run. Judge each claim before reading the verdict.

**"Telling Claude Sonnet 5.5 to think less is a dependable way to shorten its reasoning."** False. A prompt doesn't reliably reduce thinking on Claude Sonnet 5.5, and the same limit applies to Claude Fable 5.2 and Claude Haiku 5.5. Lower the effort level, the setting that steers how much Claude thinks.

**"Adaptive thinking is eligible for zero data retention with no conditions."** False. On `/v1/messages` it is eligible for zero data retention, but restrictions apply to Covered Models. It is also eligible for HIPAA on that endpoint.

**"Claude Sonnet 4.6 can use adaptive thinking on Microsoft Foundry (hosted on Anthropic)."** True. That platform and Claude Models on Google Cloud (Google managed) both offer it through the Messages API on four Sonnet versions (5.6, 5.5, 5, and 4.6) and on Claude Haiku 5.5.

**"A platform that lists Claude Mythos 5.2 also lists Claude Mythos Preview."** False. The Claude API lists both for adaptive thinking. Google-managed Google Cloud and Anthropic-hosted Foundry list Claude Mythos 5.2 without Claude Mythos Preview, and Microsoft Foundry (hosted on Azure) lists neither.

**"Switching Foundry hosting from Azure to Anthropic adds Managed Agents to the adaptive thinking availability."** False. The switch widens the model choice, yet both Foundry options show adaptive thinking through the Messages API alone. Managed Agents has no entry under either one.